A new field or variant can disappear without any error when hand-written code in anthropic-sdk-python lists items copied from generated code and the generated side later grows. Three cases are named as exposed to this: literals covered by a map, union members tracked by a tuple, and fields folded by an accumulator. Every hand-made list of this kind must therefore have a test comparing it against the generated type it came from. The repository's `CLAUDE.md` makes this check, known as a tripwire test, mandatory.